**Signing in to Claude for Government before single sign-on exists**

When an agency first sets up Claude for Government, single sign-on isn't connected yet, so the first administrator needs another way in. That person goes to the agency's Claude for Government address, adds `/gateway`, and uses the sign-in page there. The page can email them a link that works one time, which is the single-use sign-in link.